**A response says "max_tokens: Field required"**

Leaving out `max_tokens` makes the Claude API answer with status 400 and a message such as `max_tokens: Field required`. Searching for that text is the wrong way for a program to recognize the failure. The Anthropic SDK has already translated the status code into a typed exception, meaning a class dedicated to that status, and the handler should catch it. For a 400 that class is `BadRequestError` in Python, TypeScript and Ruby, `BadRequestException` in Java and PHP, and `AnthropicBadRequestException` in C#. String matching should be avoided for every other status as well.